Every quarter, a platform engineer at a game studio runs a Java cleanup tool that inventories the organization's keys for Claude and removes stale administrative ones. She wrote it against SDK 3.22.0, and now she is planning an upgrade.

Most of the tool rests on features that Anthropic Java SDK 3.22.0 (2026-12-14) added: listing Admin API keys, reading, updating and deleting them, filtering the API key list by type and principal, and a `key_type` field.

One of those did not last. Version 3.26.0, released 2026-12-21, removed the endpoint that deletes Admin API keys. Her inventory step can keep listing keys, filtering them and reading `key_type`, but the step that deletes Admin API keys has to come out of the tool, since it depends on the removed endpoint.